Before launching a veterinary clinic's appointment assistant, a Python developer fills in a release checklist with a column for "stable or beta". The assistant uses `client.beta.messages.tool_runner` from the Anthropic Python SDK, and the developer wonders whether moving from `claude-opus-5-6` to `claude-sonnet-4-6` would let them write "stable".

Changing the model does not change the answer. The SDK tool runner, the helper that runs tools when Claude calls them, handles the request/response cycle and manages conversation state, is in beta on every model. None of the supported models offers it as generally available, whether that is `claude-fable-5-2`, `claude-haiku-5-5` or `claude-opus-4-5-20251101`. The checklist entry should read "beta" for any model choice. If the clinic later needs human-in-the-loop approval, custom logging or conditional execution, the developer should write the manual loop instead of using the tool runner.